To inventory which plugins his engineers actually use, a DevOps lead had been messaging people one by one, because his company's Claude Code telemetry named only the official ones. Everything else appeared as `third-party` or had no name at all.

A single setting replaces the survey. When an organization exports Claude Code's OpenTelemetry events to its own backend, names of plugins from the community and third-party marketplace tiers appear once this is set:

```shell
OTEL_LOG_TOOL_DETAILS=1
```

It affects two events. Without it, the plugin loaded event reports `plugin.name` and `marketplace.name` as the literal string `third-party` for those tiers, and the plugin installed event omits the name fields for non-official plugins. Official-tier names are reported as they are in the loaded event either way, which is why only those showed up in his data.